An on-call engineer wakes to an alert: the overnight data-cleanup agent stopped because it ran out of its allowance. Her runbook treats every early stop as a crash and says to rerun the job from scratch, which would mean paying for the same work twice.

For a Claude Managed Agents session with a budget, an enforced spend cap available under the `managed-agents-2026-04-01` beta header, the stop reason `budget_reached` is a pause, not a failure. The session sits in `idle`. Its files, tool state and conversation stay intact, the container still holds whatever the agent wrote before the cap, and its usage reflects everything spent so far. Nothing needs to be rerun.

She can inspect the paused session with `sessions.retrieve`. If the job should finish, she raises the cap above the consumed cost with `sessions.update`, and the work continues from where it stopped.